**Best practices for stdio MCP servers**

The plugin-dev mcp-integration reference lists best practices for stdio servers, the Model Context Protocol (MCP) servers that a Claude Code plugin runs as local child processes. Among them: paths should be absolute or built from `${CLAUDE_PLUGIN_ROOT}`; configuration should arrive through args or env, not stdin; and server crashes should be handled gracefully. Logs should go to stderr and not to stdout, since stdout carries the MCP protocol.